**Q: I assume `/wrap-up` in launch-your-agent regenerates `agent-overview.html` from scratch every time?**

It doesn't. The page normally exists already from the Claude Managed Agent build, so the `wrap-up` skill in anthropics/launch-your-agent tells Claude to edit only the slots that changed: the status pill, top-bar IDs and stat cells, run-log `<tbody>` rows, eval verdicts, the schedule with next run times, Console links for the key's workspace, and the v1/v2 next directions. Styling lives in the sibling `overview.css`, which is linked and never inlined.

A full write happens only when something is absent. If either `agent-overview.html` or `my-agent/overview.css` is missing, Claude first uses `cp` to copy the CSS from the launch-your-agent skill's `references/` folder, then writes the HTML once.